**Q: What's a better way to collect input at the end of a product demo than just opening the floor?**

Frame the question. The stakeholder-update skill in Anthropic's product-management plugin, in its tips for a stakeholder review or demo, says that "What feedback do you have on X?" is better than "Any thoughts?" Once people respond, the skill recommends capturing their feedback visibly and committing either to address it or to explain why it will not be addressed. It also advises setting expectations about what kind of feedback is actionable at the current stage of the work.